A finance lead at a home health agency has borrowed an older laptop and wants to know what to set up before querying a stack of agreements. The Contract Reasoning skill in Anthropic's Claude for Healthcare plugin has one basic requirement for its documents server, the local program that extracts contract text: Node.js ≥ 22.13 must be on the PATH. He doesn't have to guess whether his version qualifies, because the server checks at startup and says plainly if Node.js is missing or too old. Beyond that, the server runs with no install at all. The one optional step is installing liteparse, a document extractor, and it is needed only for scans and Office formats. If his agreements are all PDFs with a text layer, a recent enough Node.js is sufficient.